Compare a nightly schedule with one that fires every 15 minutes on a self-hosted Claude Managed Agents server, and suppose both hit a rate limit. The nightly run is attempted again at 2-minute intervals for as long as an hour. The 15-minute run is not attempted again, because anything more frequent than hourly is excluded. This is the retry behavior that the server applies to scheduled deployments when a run meets a temporary error.